An administrator who wants to see how much a Claude Platform organization uses and spends will find two APIs with nearly the same name. The word "Analytics" tells them apart. The one without it, the Usage and Cost API, is the legacy interface for usage and cost data. The one to use for tracking that data is the Usage and Cost Analytics API, which is in beta.